**Q: New to MCP, though I know HTTP caching fairly well. Does the protocol have some way for a server to say who is allowed to reuse a cached response?**

It does, through the `cacheScope` field. In the Model Context Protocol 2026-07-28 schema, cacheable results such as `ReadResourceResult` (for `resources/read`) and `ListResourceTemplatesResult` (for `resources/templates/list`) carry `cacheScope` to indicate the intended scope of the cached response. It accepts exactly two values:

```ts
cacheScope: "public" | "private";
```

They are analogous to HTTP `Cache-Control: public` and `Cache-Control: private`. A `"public"` response holds no user-specific data and MAY be served across authorization contexts. A `"private"` response MAY be reused only within the same authorization context. Both result types require the field, which they inherit from `CacheableResult`.